# Version guide: approval behavior of built-in tools in Claude Desktop on 3P

Built-in servers are MCP servers bundled in Claude Desktop on third-party (3P) deployments. They are versioned with the app: a version that lacks a server omits it from **Add server**, reports it as not included under **Test this connection**, and drops a deployed entry until Claude Desktop is upgraded. Approvals also depend on the version. The thresholds below apply to tools that `toolPolicy` does not cover.

- **19.28495.1 or later.** The prompt for a write tool in a task or chat can offer **Allow for this task**. The approval lasts until the user archives or deletes the task or quits Claude Desktop.
- **19.39161.1 or later.** For a task in Auto mode, the safety classifier rules on each built-in write call and no prompt appears. This includes scheduled runs in the Claude tab, calls by subagents, and irreversible GitHub actions such as merging a pull request. A few cases still prompt, including eleven Microsoft 365 tools. Versions before 19.39161.0 ask before each call in Auto mode too.
- **20.3155.0 or later.** The Microsoft 365 connector's read-only tools run without asking in the Claude tab.
- **20.12914.0 or later.** The classifier also handles most Microsoft 365 write tools in a Code session in Auto mode, the default starting mode for new Code sessions; earlier versions ask there. Approvals for most Microsoft 365 write tools can also last longer.
- **20.24353.0 or later.** An **Allow for this task** approval can survive quitting and reopening the app, for up to four hours after it was given, unless `mcpPersistentAlwaysAllowEnabled` is `false`.